**List of platforms for Claude message threads?**
*My notes say first-party API only. Still true?*

Your notes are too narrow. Message threads, which let a Messages API client send only new messages on each turn, are supported on four platforms:

- the Claude API
- Claude Platform on AWS
- Claude Models on Google Cloud (Anthropic managed)
- Microsoft Foundry

The status is beta on each of the four, and the required beta header is `message-threads-2026-08-12`. One related capability covers fewer platforms. The only form of threshold compaction that threads accept, the `compact_20260112` edit with `pause_after_compaction` set to `true` and no `instructions`, is available on the Claude API, Claude Platform on AWS, and Claude in Microsoft Foundry.